**The agent loop and its three stopping points**

The agent loop is the cycle in which a Claude agent keeps executing its tools. An effective agent continues until one of three things happens: it reaches an iteration limit, it encounters an error, or it meets its success criteria. Working iteratively in this way allows the agent to correct its course and refine what it has produced.